**I'm listing CA fingerprints before removing an MCP tunnel install. What do I write down for an added host, or for an install that's halfway through swapping its CA?**

Those two cases differ from an ordinary install of a Claude Enterprise MCP tunnel stack.

An added Docker Compose host uses the certificate authority (CA) of its first host, the host that was set up first. For it, record each fingerprint of the first host whose certificate it uses.

An install partway through a CA replacement counts the old CA's fingerprint, taken from your records, plus any new fingerprint that the print command shows.

Also note any CA that is still being served after a return to the old CA, or by an install for which the command prints nothing.